**Automated checks on images in Claude**

Automated checks on images are a safety feature that applies to Claude Opus 5.6 and Claude Sonnet 5.6 on individual and Team plans. If one of these checks flags an image in a response, Claude stops that response and tells the user. The checks can make mistakes, so being flagged does not always mean that the user did something wrong.